**Supplier quoted bare numbers with no currency. What goes in the currency field?**

Null. In the claude-for-manufacturing plugin's supplier-bid contract, `currency` on the supplier bid record is a required field of type string or null. It holds the ISO code as the supplier stated it. When the supplier did not state one, the field is null, and it is never assumed from the supplier's country. Knowing where the supplier is based does not change that value. This matches the contract's general rule that every value on the record is what the supplier stated.